Canceling a message batch and deleting one are different operations in the Anthropic Go SDK (anthropic-sdk-go), with different HTTP verbs and result types. A cancellation is a POST to /v1/messages/batches/{message_batch_id}/cancel that yields an `*anthropic.MessageBatch`, and its method is `client.Messages.Batches.Cancel`. A deletion is a DELETE on /v1/messages/batches/{message_batch_id} that yields an `*anthropic.DeletedMessageBatch`, and its method is `client.Messages.Batches.Delete`. Each also returns an `error`.

```go
// cancelBody is an anthropic.MessageBatchCancelParams
batch, err := client.Messages.Batches.Cancel(ctx, messageBatchID, cancelBody)

// deleteBody is an anthropic.MessageBatchDeleteParams
deleted, err := client.Messages.Batches.Delete(ctx, messageBatchID, deleteBody)
```